**The Architecture of the Zoom Windows Meeting SDK**

The Zoom Windows Meeting SDK is a native C++ SDK for embedding Zoom meetings in Windows desktop applications. The zoom-meeting-sdk-windows skill, which belongs to the partner-built Zoom plugin in Anthropic's knowledge-work-plugins GitHub repository, organizes its teaching of this SDK around one claim: the architecture is consistent, and every feature works the same way.

That shared way of working is a universal 3-step pattern:

1. Get the controller (the singleton pattern).
2. Implement an event listener (the observer pattern).
3. Register the listener and use the feature.

A developer who has learned these steps can, according to the skill, implement any of the SDK's 35+ features just by reading the SDK headers. The pattern is set out in `concepts/sdk-architecture-pattern.md`, the SDK Architecture Pattern document. The skill labels it the "master" document and the most important one, and lists it first both for implementing a specific feature and for understanding the architecture as a whole.

A companion document covers the layout of the services themselves. They form a singleton hierarchy, a tree of services 4 levels deep, and `concepts/singleton-hierarchy.md` is the skill's guide to navigating it.

Two locations in the SDK turn the pattern into practice for a given feature:

```
SDK/x64/h/meeting_service_interface.h
SDK/x64/h/meeting_service_components/
```

The skill says to find the feature's controller in the first, find the feature's header in the second, and then proceed in the order Get controller → Implement listener → Use methods.